Failed API requests, and sessions that can go silent for several minutes, follow when PgBouncer switches mode under self-hosted Claude Managed Agents with neither PgBouncer nor the servers restarted. This matters when keeping PgBouncer but leaving transaction mode before upgrading to 0.20.0. Operators of their own PgBouncer avoid it by issuing PgBouncer's `SHUTDOWN` command and starting it back up after the edit. The edit gives `pool_mode` the value `session`, in `pgbouncer.ini` or the provider's settings, per-database and per-user overrides included.